**Q: For my code generation prompt I'm checking format, syntax, and whether the code solves what was asked. I have to pick one grading method for all three, right?**

You don't, and splitting them works better. Claude Academy's course on Claude with Google Cloud's Vertex AI divides these three prompt evaluation criteria between two grader types. Format (only Python, JSON or regex comes back, with no explanation) and Valid Syntax (the produced code has valid syntax) work well with a code grader, which checks outputs programmatically with custom code. Task Following (the response directly addresses the user's task with accurate code) is better suited to a model grader, which uses another AI model to assess the output. The reason for that choice is the model grader's flexibility.